A freelance developer is building checkout for a client's booking site. He keeps switching between reading help articles about payments and working against the payment service itself, and he wants an AI agent that can reach both.

The Stripe Model Context Protocol (MCP) server covers both needs. According to the Stripe connector's listing in the Claude marketplace, the server defines a set of tools for AI agents, and those tools serve two purposes. One is interacting with the Stripe API. The other is searching Stripe's knowledge base, which includes documentation and support articles.

The listed tool names reflect the two purposes: `search_stripe_documentation` names a documentation search, while tools such as `stripe_api_read` and `stripe_api_write` carry the API in their names. The developer gets the server's tools by opening the Stripe listing and choosing "Add to Claude."